`claudeAiImport.allowedOrganizationUuids` is a string array in Claude Desktop on 3P (third-party deployments). When it is set, users import by sign-in only, and only from Claude.ai organizations whose IDs it lists. It narrows the `enabled` attribute, turns nothing on by itself, and leaves `automatic3pImport` unaffected. An empty list, or one that cannot be read, allows no organization, so no import is offered, whereas a null or empty string counts as unset. Every import is reported to your OpenTelemetry collector with its organization's ID; set `otlpDesktopLogLevel` to `info` to receive the report.